During code review at a language school, a colleague flags the last branch of a parser: `else: raise ValueError("unknown block")`. The parser belongs to the service that approves or blocks teachers' requests to Claude.

The colleague is right. This is an AI security server for Inference hooks (Claude Enterprise organizations only), and the known block types are `text`, `tool_use`, `tool_result`, and `attachment`. Any other `type` is a forward-compatible addition. Such a block guarantees only its `type` field. The policy may look at whatever else the block contains, but it must not reject the request because the type is unfamiliar. A Python version that complies:

```python
KNOWN = {"text", "tool_use", "tool_result", "attachment"}

if block["type"] not in KNOWN:
    extras = {k: v for k, v in block.items() if k != "type"}
    # inspect extras if useful; never reject for the type alone
```